An authorization code can survive a refused exchange in signing in with Claude, a Beta Service. If **Offline access** gets disabled between the person's approval of an `offline_access` request and the code exchange, the exchange is rejected but the code isn't consumed. Re-enable the setting and submit the code a second time before it expires. The rejection arrives as `unauthorized_client`. When the same error on a code exchange stems from anything else, your Anthropic account team is the contact.